claude.ai/directory/manage is where all plugins for Claude are now submitted and managed, according to the README of the anthropics/claude-plugins-official repository. A plugin accepted there is served across Claude products. The README tells third-party developers to use this address and not to open a pull request on the GitHub repository, since pull requests to that repository are not monitored.